**What `allowed-tools` does not do in Claude Code**

The `allowed-tools` frontmatter field of a Claude Code skill pre-approves the tools it lists, but it does not confine Claude to them. A tool missing from the list is still callable, subject to your permission settings. Being on the list is also no guarantee that a shell command runs: in auto mode, the classifier can block a Bash or PowerShell command even though the skill names it in `allowed-tools`.